The Twelve Data connector for Claude has monitoring and search abilities in addition to prices and fundamentals. It can monitor earnings calendars, IPO calendars, dividends, splits and market movers. Its Claude marketplace listing also says it can search and filter instruments, and gives three criteria for doing so: exchange, type or country.